To get a deep, multi-agent vulnerability scan of just the changes in a pull request, add the GitHub Actions job of the Claude Security plugin for Claude Code. Two conditions limit where it belongs. First, every person with push access must be trusted, because content added to the branch can steer the scan, get executed by it, and trigger model requests on the job's credential. Second, a public repository risks exposing a live vulnerability through the posted review, the job summary, or the report artifact. Scanning in a session avoids that disclosure.